Before syncing her museum's internal Claude plugins into a staff catalog, a developer sketches which columns depend on what. The museum runs Claude Enterprise with its own encryption key, and she wants to know which catalog columns would be affected if that key went offline.

The Plugins API, which inventories and manages plugins in a Claude Enterprise organization, draws a precise line. When the organization uses a customer-managed encryption key, each plugin version's files are encrypted with it, along with five fields:

- `display_name`
- `description`
- `manifest_version`
- `release_notes`
- `components`

She marks those five columns, plus the "download files" button, as key-dependent. During a key outage, reads normally return the five fields as `null` and the remaining fields as usual, while archive downloads return `400`. The API is not available to Claude Platform (Claude Console) organizations or to organizations with HIPAA readiness enabled.